**Extraction pipeline pins one tool by name. Can it also use extended thinking?**

*We always point `tool_choice` at our `record_invoice` tool so the output is predictable. I'd like Claude to reason first on messy invoices. Do those two settings combine?*

They don't. On the Claude API, a request with extended thinking enabled (the fixed budget set through `budget_tokens`) accepts only `auto` or `none` for `tool_choice`. Naming a specific tool forces tool use, and so does `any`. Either one gets a 400 `invalid_request_error`:

```text
Thinking may not be enabled when tool_choice forces tool use.
```

To keep extended thinking on for those invoices, change `tool_choice` to `auto` or `none`. A request that has to force `record_invoice` can't have extended thinking enabled at the same time.